**Q: I've wrapped our linter as a custom tool for Claude Managed Agents. It gives me a summary line in PHP. In what shape do I hand that back?**

Wrap it in a content block. The `content` field of a `user.custom_tool_result` event is an array of blocks, and a text block has a `type` of `text` plus the `text` itself:

```php
// $event is the agent.custom_tool_use event
$client->beta->sessions->events->send(
    $session->id,
    events: [[
        'type' => 'user.custom_tool_result',
        'customToolUseID' => $event->id,
        'content' => [['type' => 'text', 'text' => 'No lint errors found.']],
    ]],
);
```

Look at the event's `evaluated_permission` before the linter ever starts. If it is `ask`, confirm the call and then run the tool. If it is `deny`, skip the linter and send no result at all.